Getting a Java project ready for Claude Managed Agents (beta) takes two steps, a dependency and a client. For the dependency, the Maven build needs groupId `com.anthropic` and artifactId `anthropic-java`, shown here at version 3.24.0.

```xml
<dependency>
    <groupId>com.anthropic</groupId>
    <artifactId>anthropic-java</artifactId>
    <version>3.24.0</version>
</dependency>
```

For the client, the class to import is `com.anthropic.client.okhttp.AnthropicOkHttpClient`. The statement `var client = AnthropicOkHttpClient.fromEnv();` yields the object on which calls such as `client.beta().agents().create()` are made.